Yesterday Renée, an operations admin, connected Asana for her events team. This morning a planner asked Claude about a project, and Claude replied that it can't reach the service. Renée is tempted to delete everything and start over.

Claude Tag has a set order of checks for a connector that fails after setup:

1. Begin with the checks at the top of the Troubleshoot Claude Tag setup page.
2. Under **Claude's access**, go to the **Channels** tab and open the page for the channel where the failure happened.
3. Confirm that the connector is listed in that channel's **Claude's access** table.
4. Rerun the test in a new thread.

Renée opens the events channel's page, looks for Asana in the table, and then starts a new thread for the retest instead of continuing the planner's earlier one.